The AdvisorWorld Reference Data plugin, listed in the Claude marketplace, has seven tools, and every one of them is read-only. Using them requires no account and no API key. The listing also sets a limit on what the results are: the tools provide reference information on U.S. state income, estate, and inheritance taxes, and that information is not tax or legal advice.